**Federation rule for an EKS pod**

A federation rule in Claude API Workload Identity Federation matches token claims and targets an Anthropic service account. For an EKS pod, `subject_prefix` matches the Kubernetes `sub` claim and `audience` matches `https://api.anthropic.com`. This example also names the issuer and workspace, and sets an OAuth scope and a token lifetime of 3600 seconds:

```json
{
  "name": "prod-inference",
  "issuer_id": "fdis_...",
  "match": {
    "subject_prefix": "system:serviceaccount:inference:inference-worker",
    "audience": "https://api.anthropic.com"
  },
  "target": { "type": "service_account", "service_account_id": "svac_..." },
  "workspace_id": "wrkspc_...",
  "oauth_scope": "workspace:developer",
  "token_lifetime_seconds": 3600
}
```